Six product lines, six workspaces: a stationery retailer organizes its Claude projects that way. Its developer plans to log in six times, once per workspace, to collect a membership roster for each, assuming that a login only sees its own corner.

One login is enough. On the Admin API endpoints under `/v1/organizations/*`, an OAuth token with the `org:admin` scope is not confined to the workspace that it is bound to. A token bound to the Notebooks workspace can manage the members of the Pens workspace too, so he exports it once as `ANTHROPIC_AUTH_TOKEN`, with `ANTHROPIC_API_KEY` unset, and covers all six.

The binding matters in one place. The organization webhooks endpoints (`/v1/organizations/webhooks`) refuse a token bound to a workspace other than the Default Workspace. Those calls need an Admin API key, or a token bound to the Default Workspace or to no workspace.